When the need is for Claude to have direct access to the user's system, an internet-hosted server is not the matching option. The fitting setup is Claude Desktop connected to a server on the same machine, installed and configured on that device. Such a server is called a local MCP server, after the Model Context Protocol, in contrast to the remote MCP servers that live on the internet and reach Claude through Custom Connectors.